Before signing an assertion that leads to a short-lived model gateway token, your HTTP callback can see which session is asking and who created it. A self-hosted Claude Managed Agents server supplies this in a JSON body sent by `POST`. The `session` object carries `id`, `agent_id`, and `environment_id`, and the `principal` object carries `issuer` and `subject`. Alongside them are `version` with the value `1`, `purpose` with the value `"inference"`, and a `request_id`. Unrecognized fields should be skipped by your code. This is the request that reaches `assertion.url` when the credential supplier is `oauth_exchange`.